**Two different beta headers both seem to enable adding and removing Claude's tools mid-conversation. On the Claude API, which do I pick?**

Pick `inline-tools-2026-09-15`. Mid-conversation tool changes, which offer or withdraw tools between turns without editing the `tools` array, are turned on by either `inline-tools-2026-09-15` or `mid-conversation-tool-changes-2026-07-01`. Where a platform accepts both, as the Claude API does, `inline-tools-2026-09-15` is the one to send. In the Python SDK, pass it to `client.beta.messages.create`:

```python
betas=["inline-tools-2026-09-15"]
```

Tool changes are still in beta. They are available on the same models as mid-conversation system messages, for example `claude-opus-5-6`, `claude-sonnet-5-6` and `claude-haiku-5-5`.